**Denials that explain themselves**

Amara teaches a coding bootcamp and gives students a Claude Code plugin that blocks risky shell commands. Students complain that the block says only "Dangerous command detected", and she tires of editing a script whenever she adds a rule.

The hook migration guide in the plugin-dev toolkit recommends replacing such a script with a prompt hook, which hands an LLM written criteria in place of running code. For Bash validation, the guide claims six benefits. The prompt hook catches all variations and patterns, and it understands intent, not just literal strings. No script file is needed, and new criteria are easy to add. Its decisions are context-aware, and a denial comes with a natural language explanation. For Amara, the last point addresses the students' complaint, provided the prompt asks for it, as the guide's does: "Return 'approve' or 'deny' with explanation."